**A Skilljar course just appeared in our Claude Academy enrollments, long after that member first imported her courses. How does it end up counted for us?**

The first import sets the rule. When a member brings a course over from Skilljar, the former course site, before enrolling in it on Claude Academy, the enrollment counts toward the organization or personal account that they were signed in to when they first brought courses over. If any of those courses counts toward your organization, courses that arrive from Skilljar later can count toward it too, which explains a late arrival in the Admin API's list.

The order matters: had she enrolled in that course on Claude Academy first, her sign-in at the time of enrolling would determine where it counts.